**When meta-summarization applies**

Meta-summarization means splitting text into chunks, having Claude summarize each chunk, and combining the results into one overall summary. The Claude Cookbook summarization guide recommends it for two situations. The first is a large number of documents, for instance many files related to the same client. The second is a single document that is very long. The guide's Python example illustrates the multi-document case by joining three related sublease documents with `text = document1 + document2 + document3` and passing the result to `summarize_long_document(text)`.